Oluwaseun is a student about to publish his first Claude Code slash command to a marketplace. It runs fine on his Mac, and he wonders what else to verify before people he has never met install it.

The command-development skill in the plugin-dev plugin provides a pre-release checklist in its marketplace-considerations reference. The checklist has five categories: Functionality, User Experience, Distribution, Quality and Support. Working on a Mac ticks only the first box under Functionality, because marketplace commands must work across environments:

```markdown
Functionality:
- [ ] Works on macOS
- [ ] Works on Linux
- [ ] Works on Windows (WSL)
- [ ] All arguments tested
- [ ] Error cases handled
- [ ] Edge cases covered
```

Oluwaseun still has to try the command on Linux and on Windows through WSL, test every argument, and confirm that error cases and edge cases are dealt with. The other four categories follow after that.